**Request bills a real customer's profile, yet I see `403 linked_billing_required`. Is there a profile setting I missed?**

Check the user profile's `access_type`. In Claude Platform linked billing (beta), this error goes to organizations that Anthropic has limited to billing customers, and one cause is a profile whose `access_type` is anything other than `passthrough`. Update the profile with this value:

```json
{
  "access_type": "passthrough"
}
```

Allow about 10 minutes for the change to take effect. This is the third cause to check, after a request that doesn't bill a customer and a profile linked to the organization that owns your OAuth app.